`zoomSdk.clearWebView()` hides the webview overlay in Zoom Apps SDK camera mode. That overlay is the app's home URL, rendered off-screen and placed on the user's camera feed by `drawWebView`. Clearing it does not stop the app, which keeps running, as the Zoom plugin's camera mode guide in Anthropic's knowledge-work-plugins repository notes.

```javascript
// Hide webview (app keeps running)
await zoomSdk.clearWebView();
```